Bucket lookup and setup is an area of work for platforms that provide Anthropic's Enterprise Frontier Safeguards (EFS) to their own customers. It includes finding buckets, reusing a linked workspace, and reviewing the setup files. A bucket here is storage that either the platform or the customer holds. Who holds it matters later: the platform's team reviews Safety Cases when it holds a customer's bucket, while a customer with their own bucket reviews their own Safety Cases, which the platform can't respond to.